**Can I double my fast mode throughput on the Claude API by splitting traffic between Claude Opus 5.6 and Claude Opus 5.5?**

No. On platforms where both models have fast mode, Claude Opus 5.6 and Claude Opus 5.5 share a single fast mode rate limit. Requests sent with `speed: "fast"` to either model draw from that same allowance, so dividing traffic between them adds no capacity.

That shared limit is separate from your standard rate limits. If the two models' combined fast mode traffic exceeds it, the API responds with a 429 error and a `retry-after` header. The `anthropic-fast-*` response headers let you track usage, and the Rate limits page in the Claude Console lists the limit.